**Self-hosted runner: the resumed-subagent notice**

The resumed-subagent notice is a message for self-hosted runners that Claude Code 2.1.333 (November 30, 2026) added. It goes to a subagent that a new Claude Code process has resumed, on any runner, and it says that earlier unpushed file changes may be gone. The subagent receives the notice one time only.